**Is there a diagnostic for an MCP tunnel client that won't connect on Helm?**

*New to this. I installed a Claude Enterprise MCP tunnel with Helm and the tunnel client never connects. Is there something built in that tells me why?*

Yes, the tunnel client has a `doctor` command. Choose a pod that isn't Ready, put its name in place of `<pod>`, and run:

```bash
kubectl -n mcp-tunnel exec <pod> -c tunnel-client -- \
  /tunnel-client doctor --config /etc/tunnel-client/config/tunnel-client-config.yaml
```

Then fix whichever check fails. The pod's status should be `Running`; if it shows anything else, treat the problem as a rollout that doesn't finish and troubleshoot by pod status. If your install has a name other than `mcp-tunnel`, use that name in the command.